Collecting the reasoning and the reply into separate Python lists takes one `match` on each block's type: `"thinking"` blocks expose `block.thinking`, and `"text"` blocks expose `block.text`. In this Anthropic Python SDK example, Claude Haiku 4.5 gets a 10,000-token thinking budget under a 16,000-token limit. The `thinking` argument enables extended thinking, which is deprecated and unsupported on Claude 4.7 and later.

```python
import anthropic

client = anthropic.Anthropic()

response = client.messages.create(
    model="claude-haiku-4-5",
    max_tokens=16000,
    thinking={"type": "enabled", "budget_tokens": 10000},
    messages=[{"role": "user", "content": "Scale a recipe for 6 people to 15."}],
)

thoughts, answers = [], []
for block in response.content:
    match block.type:
        case "thinking":
            thoughts.append(block.thinking)
        case "text":
            answers.append(block.text)
```